Data leakage and harmful actions can be limited even after attackers have compromised an AI agent's behavior, by using output controls that constrain what the agent can produce. On the way in, malicious instructions can be rejected at the boundary through input validation, before an agent processes them. Both count as prevention, meaning they stop threats before they start, whereas monitoring and response catch threats once they have emerged. The distinction is drawn in Anthropic's Zero Trust for AI agents guide.